A community librarian, Esi, is preparing a class on health apps and wants to tell attendees exactly which parts of a medical record Claude could look up for them.

The athenahealth (beta) listing on the Claude marketplace answers this with its list of tools. The athenaPatient MCP connector, which links Claude to a user's athenahealth medical record, provides 13 tools, and every name begins with the prefix `get_patient_`:

```
get_patient_allergies_and_intolerances
get_patient_care_plan
get_patient_current_health_conditions
get_patient_current_medications
get_patient_diagnostic_reports
get_patient_encounter_notes
get_patient_encounters
get_patient_goals
get_patient_info
get_patient_lab_results
get_patient_procedures
get_patient_vaccinations
get_patient_vitals_observations
```

Esi can hand out this list as written. The names show the record categories involved, from allergies, medications and vaccinations to encounters, lab results and vitals. She can also tell the class that each user decides what information Claude can access.